Fatima, an engineering manager, finds that her team's Claude Code shortcuts are explained inconsistently. One file holds a whole tutorial, while another has setup steps nowhere at all. She wants a rule for what goes where.

The plugin-dev plugin's command-development skill assigns slash command documentation to four locations. The command file holds core usage, examples and inline explanations. The README holds installation, configuration and troubleshooting. Separate docs hold detailed guides, tutorials and API reference. Comments hold implementation details for maintainers.

Sorting her team's material by that scheme, Fatima moves the long tutorial out of the command file and into a separate document, leaving basic usage and examples behind. The missing setup steps go into a companion README, next to configuration and troubleshooting. Notes on how the command works internally become comments, since their readers are the people who will maintain it.